# Comparison: a deactivated organization versus one with no seat tier in Claude for Government

Organization owners use the Readiness page in the Claude for Government organization admin portal when they first set up an organization, or when they need to learn why their users can't use Claude. The page shows what is still missing before members can use Claude and where each item is resolved. Two of its checks affect the organization as a whole, yet they differ in effect and in who acts.

| | **Activate the organization** | **Assign a seat tier to the organization** |
| - | - | - |
| Meaning when unfinished | The organization has been deactivated. | No seat tier is available to the organization. |
| Effect on members | They cannot sign in while it is inactive. | None of them can be given a seat until a tier is available. |
| Who clears it | Anthropic | The organization owner, or whoever the step names |

Deactivation has a further consequence: while the organization is inactive, none of the other readiness checks can be cleared. An owner who sees both of these checks unfinished therefore cannot solve the seat tier problem first. Anthropic has to clear **Activate the organization** before the seat tier step can be completed.

With an active organization, the missing seat tier is a narrower problem. It prevents seats from being given out, so the owner should read the step to see whether it is theirs to clear or whether it names someone else.